**Is an image allowed on the result of a `type` action?**

*I thought only `screenshot` and `zoom` results could carry pictures, so I've been replying with plain `OK` to everything else.*

Those two are the members that need an image, but there is a useful extra case. When a batch of Claude computer use calls ends without `screenshot`, your application can capture the screen itself and attach it as an additional `image` block on the batch's last result:

```json
{
  "type": "tool_result",
  "tool_use_id": "toolu_01Ppr3sZ3TnE9m6VUu4RyH2K",
  "toolset_name": "computer",
  "content": [
    { "type": "text", "text": "OK" },
    {
      "type": "image",
      "source": {
        "type": "base64",
        "media_type": "image/png",
        "data": "iVBORw0KGgo..."
      }
    }
  ]
}
```

Doing this with `computer_toolset_20260801` means Claude always receives the current state of the screen. It also saves a round trip compared with waiting for Claude to request a screenshot.